**Extending the collector function got partial output flowing in the sample Python async tool loop. Is that the whole change for progress updates?**

No, a second function needs work. After `take_finished`, which waits for and collects results, change `add_results`, which puts them into `messages`. It has to follow the rules for the case where one of Claude's responses is left out of `messages`, as the loop does after a stop such as `max_tokens`. For that, `add_results` must tell a call's first running result from a progress update. The `status` field on the `tool_result` block can't make the distinction, because it's the same in both: `"running"`. This applies to async tools on the Claude Messages API.